**Q: Putting together a reminder calendar for our MCP tunnel in Claude Enterprise. Which expiry dates can actually take it down?**

Three kinds of credential matter: the connect token, the server certificate, and the certificate authority (CA). When any one of them expires in the tunnel stack, which is the software you installed to run the tunnel, requests through the tunnel fail. Give each credential its own reminder rather than one shared entry.

The exact list depends on the install's certificate option: setup token, your own CA, or your own server certificate. The connect token applies under all three. For the server certificate and the CA, the option decides where the expiry date is found and what you must do before it arrives.